**Runbook: a computer use history is nearly full on a model with preserved thinking**

*Applies to:* agents that use Claude's computer use tool on the Claude API and have accumulated many screenshots.

**Step 1. Confirm the model type.** If the model does not have preserved thinking, prune (remove older screenshots) and stop here. If it does, continue.

**Step 2. Prefer compaction.** On-demand compaction, a beta feature, is the method for shortening history on these models. Do not delete screenshots as a first move.

**Step 3. Know the hazard.** Taking out a screenshot invalidates every thinking block that comes after it in the existing history. Sending a request with those blocks still in place can produce a 400 error.

**Step 4. If compaction is not an option, prune in batches.** Remove several screenshots together and drop the invalid thinking. Claude carries on without that reasoning, and output token use can rise.

**Step 5. Choose who drops the blocks.**

| Your `thinking.type` | Action |
| --- | --- |
| `"adaptive"` | Let the API drop them: send the `thinking-binding-controls-2026-08-01` beta header and set `thinking.block_binding.prefix_mismatch_behavior` to `"drop_block"`. |
| `"disabled"` or `"between_tools"` (on a model that accepts it) | `"drop_block"` doesn't work. Your application removes every `thinking` and `redacted_thinking` block after the earliest pruned screenshot. |

**Step 6. Keep the settings on.** In the adaptive case, the header, the `"adaptive"` type and `"drop_block"` belong on the first pruned request and on each request after it, not only on the turn when pruning happened.